A customer-support agent for a bicycle shop looks up an order, checks a shipment and then replies. Its developer reuses repeated input across Claude API requests with prompt caching, and asks whether Claude's reasoning before each lookup needs its own home-made store to benefit.

In a tool loop, thinking blocks are cached with the tool results that follow them. A thinking block holds the reasoning that led to a tool call:

```text
User:      Where is my order?
Assistant: [thinking] [tool_use: order lookup]
User:      [tool_result: shipped]
```

Here the `thinking` block is cached together with the `tool_result` after it. The developer sends the assistant message back whole, with its `thinking` and `redacted_thinking` blocks in original order, followed by the result. The `thinking` setting should stay fixed until Claude gives its full response, since changing it between a call and its result makes cached messages miss.